Developers who need a FedRAMP environment (FedRAMP certifies cloud services) should go through a cloud provider, Anthropic advises: either Google Vertex with Assured Workloads or Amazon Bedrock in AWS GovCloud, each at the High level. The reason is that Anthropic's own direct access, which includes Claude Platform on AWS, lacks FedRAMP authorization today. These are the routes for reaching the Claude API under that requirement.